`concurrency: ant-apply` on a GitHub Actions job keeps `ant apply`, the Claude CLI command that syncs resource files with the Claude API, to one run at a time. The setting is needed because the CLI blocks a second run only when the same user starts both on the same machine with the same lockfile. Pair it with `ref: main` on checkout, which gives a queued run the previous run's `claude-lock.json` commit.

```yaml
jobs:
  apply:
    concurrency: ant-apply
    steps:
      - uses: actions/checkout@v5
        with:
          ref: main
```